Nobody at a digital marketing agency can say how many container setups its agents use. One person made a setup for chart work, another for landing pages, and the IDs are scattered across chat messages. A developer decides to write a small command-line tool that adds a setup, looks one up, or prints them all.

In Claude Managed Agents these setups are environments, reusable templates for agent containers, and three HTTP endpoints cover the tool's commands:

| Command | Request |
| --- | --- |
| Create | `POST /v1/environments` |
| Get one | `GET /v1/environments/{id}` |
| List | `GET /v1/environments` |

The list endpoint is paginated with the `limit` and `page` parameters. A tool that makes a single list request may therefore print only part of the inventory, so the developer has the "print all" command go through every page of results.